Subtitle timing rules at a video-captioning service change every few months. The developer's update script re-sends the whole rule bundle the same way it was first uploaded, and the account now holds four near-identical bundles while the agent still points at the oldest.

On Claude Platform that bundle is a custom skill, a package of instructions that a Claude Managed Agents agent can use, and the Skills API has separate calls for a new skill and a new revision. `POST /v1/skills` creates a new skill, which explains the duplicates. To revise one that already exists, post to its versions path with the skill's ID in place of `{id}`:

```
POST /v1/skills/{id}/versions
```

For the skill `skill_abc123`, the path is `/v1/skills/skill_abc123/versions`. The revisions then stay under the one skill ID that the agent definition refers to.